**I'm new to this. What would a small Python script for benchmarking Claude's effort levels look like?**

Loop over the levels and vary nothing except `effort`, the Claude API setting for tokens spent per response. Time each call with `time.monotonic()`, then print output tokens, thinking tokens and seconds. This Python SDK version uses `claude-opus-5-6`; drop any level that your model lacks.

```python
import time
import anthropic

client = anthropic.Anthropic()
prompt = "Should a team of 6 engineers split its monolith? Answer in under 200 words."

for effort in ("low", "medium", "high", "xhigh", "max"):
    started = time.monotonic()
    response = client.messages.create(
        model="claude-opus-5-6",
        max_tokens=16000,
        output_config={"effort": effort},
        messages=[{"role": "user", "content": prompt}],
    )
    seconds = time.monotonic() - started
    details = response.usage.output_tokens_details
    thinking = details.thinking_tokens if details else 0
    output = response.usage.output_tokens
    print(f"{effort}: {output} output, {thinking} thinking, {seconds:.1f}s")
```

Swap in real requests from your app for `prompt`.